**Just did the org admin login, and my config has both provider blocks. Good to run `terraform apply` on my agents now?**

Switch profiles first. In a configuration with an `alias = "admin"` block and an unaliased `provider "anthropic"` block, the unaliased one uses the active `ant` profile when you work at a terminal. The `org:admin` login made `admin` active, but Managed Agents resources on the Claude API need a credential that acts in one workspace.

```bash
ant profile activate <profile>   # your workspace login
```

The aliased block names its organization-level profile through `profile = "admin"`, so that profile doesn't have to be active. If you have no workspace login yet, run `ant auth login --profile default`. This applies to the Anthropic Terraform provider, which is in beta.